**Q: Breakout room settings in the Zoom Windows Meeting SDK: one struct passed in one call, correct?**

Correct. You declare a `BOOption` struct, fill in the fields you want, and pass it to `SetBOOption` on the Creator interface, `IBOCreator`, which the meeting host receives. The call returns a bool that tells you whether the options were applied successfully. The Zoom plugin in Anthropic's knowledge-work-plugins repository follows this pattern in its breakout rooms example, where a single `BOOption` carries the timer settings, the closing countdown, participant permissions, webinar options and the per-room user limit. A shortened version looks like this:

```cpp
void ConfigureBreakoutRooms(IBOCreator* creator) {
    if (!creator) return;

    BOOption option;
    option.IsBOTimerEnabled = true;
    option.timerDuration = 15;  // 15 minutes

    bool success = creator->SetBOOption(option);
    std::cout << "[BO] Configure options: " << (success ? "OK" : "FAILED") << std::endl;
}
```